Seeing how Claude API usage rises and falls over the course of a day calls for hourly intervals. In the legacy Usage and Cost API, supported for Claude Console organizations, that granularity defaults to 24 buckets and tops out at 168, which corresponds to seven days of hours. On `/v1/organizations/usage_report/messages` its name is `1h`:

```text
bucket_width=1h
```

Developers who are beginning a new integration should use the Usage and Cost Analytics API, which is in beta.